After a three-month Claude Code pilot at a drone-inspection software company, the director asks two things about each participating engineer: roughly what it cost, and what it did for their output. The developer's current plan is a survey.

The Claude Code Analytics API addresses both halves, because it provides estimated costs and productivity metrics per user. Its cost figures are estimates and should be presented that way in the pilot report. It is one of two sources of per-user Claude Code data. The other is the cost endpoint of the Usage and Cost Analytics API (beta), which returns a per-user cost breakdown when called with `products[]=claude_code&group_by[]=actor`. For this director, who wants productivity measures next to the money, the Claude Code Analytics API is the fit.